The `stop_reason` field of a Claude Messages API response tells a tool loop when new input can be added. While a server tool (one that the API runs, such as web search) is waiting behind your client tool calls, keep continuing the turn. A value of `tool_use` or `pause_turn` means the turn still needs to be continued. Once a response arrives with any other value, put the input in a new user message at the end of the same `messages` list.

```python
if response.stop_reason not in ("tool_use", "pause_turn"):
    messages.append({"role": "assistant", "content": response.content})
    messages.append({"role": "user", "content": "Now summarize the article."})
```

The sample uses the Python SDK.